# Code review: change request "Move all Claude Desktop users to Claude Enterprise"

The organization runs Claude Desktop with a cloud provider on Linux and Windows and uses a Claude apps gateway. The request removes the cloud provider keys, deletes `forceLoginMethod` from `C:\Program Files\ClaudeCode\managed-settings.json`, and adds this to `/etc/claude-desktop/managed-settings.json`:

```json
{
  "importThirdPartyHistoryIntoOrgUUID": YOUR-ORGANIZATION-UUID
}
```

**1. Quote the ID.** On Linux the organization ID is a JSON string. The key belongs at the top level of the existing object, alongside the keys that stay. `forceLoginOrgUUID` can be added but isn't required:

```json
{
  "importThirdPartyHistoryIntoOrgUUID": "YOUR-ORGANIZATION-UUID",
  "forceLoginOrgUUID": "YOUR-ORGANIZATION-UUID"
}
```

**2. Check every Claude Code location.** Claude Code's managed settings are separate from Claude Desktop's configuration. Only one Windows file was edited, but they can also sit in the `managed-settings.d` folder in `C:\Program Files\ClaudeCode\` and in the `Settings` value under `HKLM\SOFTWARE\Policies\ClaudeCode`.

**3. Remove both gateway keys.** Moving everyone means deleting `forceLoginGatewayUrl` as well as `forceLoginMethod`, wherever either is set, while the remaining keys stay. On any computer left with no Claude Code managed settings, set `parentSettingsBehavior` to `"merge"`.

**4. Look at `allowedProviders`.** If Claude Code's managed settings define this list, it must contain `"anthropic"`. Tasks in Claude Enterprise need the value in order to start, and so do Code sessions and terminal Claude Code that aren't using the gateway.

**5. Plan a login restriction.** Removing both keys or adding `"anthropic"` lets Claude Code in a terminal accept Anthropic accounts from outside the organization. Restrict login to the organization to limit those sign-ins.